**Hiding the import reminder in Claude Desktop on 3P**

When a computer holds earlier Claude sessions that haven't been imported yet, Claude Desktop on third-party (3P) points this out as the user begins a new chat or task. The notice reads **Pick up where you left off** and offers **Start import**, which leads to **Settings > Import & export**. Administrators who don't want users to see it can suppress it in the managed configuration: under `claudeAiImport`, the value `off` goes on `bannerBehavior`.